A startup check in a tide-table agent's script compares `MARINE_API_KEY` with the format the data provider issues, and it fails every time on Claude Managed Agents. The developer suspects the key was saved incorrectly.

The key is fine. It is stored as an `environment_variable` credential in a vault, the Managed Agents credential store, and sandbox code that reads such a variable receives an opaque placeholder. The real value is swapped in at egress, as the request leaves the sandbox, under two conditions. The placeholder must sit in the request's headers or body, never the URL path, and the request must go to one of the credential's allowed hosts.

He removes the format check, has the script send the variable verbatim in a header, and confirms that the provider's host appears in `networking.allowed_hosts`. Self-hosted sandboxes don't yet support this credential type.